**`display: "summarized"` timing on Claude Sonnet 5.6**

The setting `display: "summarized"` returns summaries of the model's thinking in the Claude API. On Claude Sonnet 5.6, each summary arrives only after the reasoning has ended, and the remainder of the response streams as usual. Claude Sonnet 5.5 differs: it streams each summary while the reasoning is in progress. A streaming client that moves to Claude Sonnet 5.6 therefore faces a wait before the summary appears, and it should be updated to show progress and to avoid timing out during that period.